**Which key services work with which Claude product?**

*We have keys in AWS, Google Cloud and Azure. What pairs with what?*

For customer-managed encryption keys (CMEK), where Anthropic encrypts certain stored data with a key from your own cloud, the pairings are:

| Key service | Products |
|---|---|
| AWS KMS | Claude Platform, Claude Enterprise |
| Azure Key Vault | Claude Platform, Claude Enterprise |
| Google Cloud KMS | Claude Platform, Claude Enterprise, Claude Models on Google Cloud (Anthropic managed) |

So Claude Platform and Claude Enterprise accept any of the three services, and Claude Models on Google Cloud (Anthropic managed) takes Google Cloud KMS keys. Claude Platform on AWS also uses AWS KMS, with setup instructions of its own.